# Questions trainers ask at the end of the course

These answers concern the Claude Academy course AI Fluency for pK-12 Train the Trainer.

**Do I have everything, or is a piece missing?**
You have the full kit once you have three items: the deck, the facilitator guide, and the learner workbook.

**Am I supposed to deliver the workshop exactly as it comes?**
The kit is built to be adapted. Take the materials to your building, fit them to your room, and deliver the 4D Framework to your colleagues in your own voice.

**I want to keep improving my own skills. Where do I go?**
Return to AI Fluency for pK-12 Educators. You can revisit it whenever you like to keep deepening your own practice.

**Who holds the copyright, and which license applies?**
The materials are copyright 2026 Anthropic and the American Federation of Teachers. They are released under the CC BY-NC-SA 4.0 license.

**Should I give my colleagues the facilitator guide?**
The facilitator guide is for you, as is the deck. The asset meant for the people you train is the learner workbook, so that is the one to pass along.

**What should I do with the workbook before sharing it?**
Try it yourself first, and then download it for your learners.